Only one line changed in a crossword publisher's clue checker: the model moved from Claude Sonnet 5 to `claude-sonnet-5-6`. The editor wants the side-by-side review to compare the two models under matching settings, and the request has never said how hard Claude should work.

The setting in question is the effort level, and leaving it unset gives different results on the two models. Claude Sonnet 4.6, Claude Sonnet 5 and Claude Sonnet 5.5 default to `high`. A Claude Sonnet 5.6 request with no effort level runs at `medium`. The request succeeds either way, so the change produces no error.

There are two ways to handle it. Setting the effort level to `high` explicitly keeps Claude Sonnet 5.6 at the level the checker used before. The alternative is to test several levels on a set of real clues and choose from the results.